At least 4–5 is the number of example conversations Anthropic recommends for a customer support prompt on the Claude API. The step comes after the company and product facts are in place: a developer writes that static content first, then shows Claude what a well-handled exchange looks like so that its replies have something to follow. Anthropic calls these exchanges sample "good" interactions, and its Python Acme Insurance example supplies five.